**Q: In a Salesforce SOQL child subquery, I just put the child object's name after `FROM`, don't I?**

No, the subquery's `FROM` takes the relationship name, not the object name. That name is usually the plural, as in this example from the API reference in the salesforce plugin of Anthropic's claude-tag-plugins repository:

```
SELECT Id, (SELECT Id, Email FROM Contacts) FROM Account
```

Here `Contacts` is the name of the child relationship on `Account`. Custom relationships take the form `ChildObjects__r`. To find the exact name, run a describe on the parent object and read `childRelationships[].relationshipName`.

Child subqueries can nest up to 5 levels; on older API versions the limit was 1.